**Bearer token on Microsoft Foundry?**

*I copied my Claude API curl command for creating a Skill over to Microsoft Foundry and kept the `Authorization: Bearer` line. Is the auth the same there?*

It differs. The Foundry request for the beta Create Skill endpoint passes the key in an `api-key` header in place of `Authorization: Bearer`. The URL changes too: it starts with your Foundry resource name and has `/anthropic` ahead of `/v1/skills`. The multipart form-data body and `anthropic-version: 2026-10-21` carry over unchanged:

```bash
curl https://$ANTHROPIC_FOUNDRY_RESOURCE.services.ai.azure.com/anthropic/v1/skills \
    -H 'Content-Type: multipart/form-data' \
    -H 'anthropic-version: 2026-10-21' \
    -H "api-key: $ANTHROPIC_FOUNDRY_API_KEY" \
    -F 'files[]=@/path/to/file'
```

The `api-key` value is the key alone, with no `Bearer` prefix.